**Placeholder files in Claude Code's Bash sandbox on Linux and WSL2**

Placeholder files are 0-byte, read-only files that can show up on Linux and WSL2 while a Claude Code sandboxed command is running. They appear at denied paths where no file existed yet, such as a protected path. One can be left behind, for instance if you move the session to the background while a sandboxed background command is still running. As long as a leftover placeholder exists, creating a file or folder under the same name can fail, including in a later session.